Twenty minutes ago a marina's berth-booking agent stalled because a stale folder sat where its saved notes should load. The developer is now tempted to discard the conversation and ask the harbor master to start over.

The existing session can be recovered. In a Claude Managed Agents self-hosted environment (beta), a memory store mount error makes the SDK worker fail its work item, leaving the session `idle` with stop reason `requires_action` and no error event. Recovery has two steps, in this order:

1. Fix the problem on the host. For the log line `something already exists at the memory store's path`, that means removing the named directory, which loses any unsynced edits in it.
2. Send `user.interrupt` to the session.

The interrupt re-queues the work, and the next claim attempts the mount again. It only triggers a retry, which is why the host repair has to come first.